A user chatting with Claude on iOS may see an offer to use messaging, the calendar or reminders come up on its own. This happens because Claude suggests an iOS app integration automatically whenever it judges that the feature would help. The person reviews the suggestion and acts on it in the chat itself, through the card or prompt that the Claude iOS app displays in the conversation.